Reviewing a colleague's draft for a payroll-spreadsheet helper, an engineer finds two paragraphs defining what a spreadsheet column is and only one line about the company's unusual overtime codes. She needs a rule for what stays.

Authors of Agent Skills, the `SKILL.md` instruction packages on Claude Platform, should start from one default assumption: Claude is already very smart. The Skill should contain only context that Claude lacks. Three questions test each piece of text:

* Does Claude really need this explanation?
* Can Claude be assumed to have this information?
* Does this paragraph justify its token cost?

The paragraphs about columns fail all three and can be deleted. The overtime codes are specific to this company, so Claude cannot be assumed to have them, and they remain in the Skill.